Freelancers upload client agreements to a small web app and get back a short digest written by Claude through the Claude API. During beta testing, the developer notices users treating the digest as final and signing on the strength of it. Nothing on the results screen says where the text came from.

That gap should be closed before the production deployment. Errors in legal summaries could lead to legal liability for the organization running the service or for its clients, and the developer needs to understand those legal implications.

The practical step is to provide disclaimers or legal notices that make two points clear:

- The summaries are generated by AI.
- The summaries should be reviewed by legal professionals.

For this app, the developer could place such a notice on the results screen beside each digest, so that a freelancer sees it while reading the summary.